**Auditing changes to a domain's SSO requirement**

Whether single sign-on is required for a verified domain is tracked separately for claude.ai and for the Console in the Claude Compliance API activity feed. When the requirement changes, the feed gains a record whose `domain` string identifies the affected verified domain. That record is the `OrgDomainSSOEnforcementUpdated` object, with the type `org_domain_sso_enforcement_updated`. The request below selects only these activities:

```
GET /v1/compliance/activities?activity_types[]=org_domain_sso_enforcement_updated
```